At a wholesale bakery, the bookkeeper has to put sales tax on a batch of records and wonders whether the accounting plugin he is considering for Claude deals with tax at all. The plugin is stub, described in its Claude marketplace listing as "Super simple AI native accounting."

Four of the tools on stub's list carry sales tax in their names:

```
add_document_item_salestax
add_entity_salestax
add_entity_salestaxes
add_salestax_to_entities
```

One name refers to a document item, and the other three refer to entities. Of those three, `add_entity_salestax` is singular throughout, `add_entity_salestaxes` has the plural on the taxes, and `add_salestax_to_entities` has the plural on the entities. These tools belong to a plugin whose listing says that any accounting operation possible in the stub application is possible by AI via MCP.